Questions about a single GoHighLevel deal, such as how to move it forward, what to do with it or how to summarize it, go to one particular skill in MakeBox's Sales Pipeline for GoHighLevel plugin. After reading everything about the deal, it names the next step and has a message or task ready. That skill is `plan-next-step`.